When a Claude Code plugin fails to load or raises a warning, `claude plugin list --json` shows the problem both as text and as structured objects. Load failures are strings in `errors`. Lesser problems, like an authoring issue or uninstalled packages, are strings in `notes`. For each string, an object with a diagnostic `type` and the names involved (plugin, marketplace, server, or file, for instance) appears in `errorDetails` or `noteDetails`. Values such as `not-cached` and `not-enabled` name what went wrong; they sit in the `cause` field, present on some `errorDetails` objects from Claude Code v2.1.349.

```bash
claude plugin list --json
```